Newsletters assembled by an agent look fine as HTML code but arrive with a squashed header, and the nonprofit's communications coordinator keeps catching the problem by eye after the fact. Anthropic's September 2025 article about the Claude Agent SDK suggests letting the model see the result. For visual tasks like UI generation or testing, it says visual feedback in the form of screenshots or renders can be helpful. Its example is close to the coordinator's: when sending an email with HTML formatting, you could screenshot the generated email and provide the image back to the model for visual verification and iterative refinement. The model would then check whether the visual output matches what was requested. In the nonprofit's setup, the rendered newsletter goes back into the agent's loop before sending, so the header can be compared with the request and revised.